Scores that track the grader's taste as much as the model's ability come from eval cases whose pass condition is a matter of opinion. Asking a Claude model for a "good" summary is the typical example, since qualified people can fairly differ over what qualifies. A sound case is one where two domain experts, working separately on an identical output, would reach the same pass or fail verdict. Such a case is said to have unambiguous success criteria.